`SetEvent` is the `IMeetingRecordingController` method that attaches a recording event listener. In the Windows local recording example of the partner-built Zoom plugin for Claude, it receives a `MeetingRecordingCtrlEventListener`, the example's implementation of `IMeetingRecordingCtrlEvent`. That listener is built with a lambda that calls `attemptToStartRecording()` when recording privilege is granted. The `SDKError` returned by `SetEvent` is compared with `SDKERR_SUCCESS`.

```cpp
g_recordListener = new MeetingRecordingCtrlEventListener(
    []() {
        // Called when recording privilege is granted
        attemptToStartRecording();
    }
);

SDKError err = g_recordController->SetEvent(g_recordListener);
if (err != SDKERR_SUCCESS) {
    std::cerr << "Failed to set recording listener: " << err << std::endl;
}
```